A member with no effective daily limit can still be capped by a weekly or monthly one, because the Claude API resolves each spend limit period on its own. For that reason, a `null` effective `amount` speaks only for the `period` of the row it appears in. Such a row, one per-member entry from the effective-limit report (`GET /spend_limits/effective`), is what the beta spend limit increase request object returns in its `spend_summary` field.